A controller at an engineering firm adds up token usage per team and gets a figure larger than the whole company's usage. He suspects a bug in his spreadsheet, but the overlap is expected. When the Claude API's Get Token Usage By Dimension endpoint (`GET /v1/organizations/analytics/usage`) is grouped by `rbac_group_id`, the RBAC group or team, it uses any-membership semantics. A user who belongs to several groups contributes their full usage to every one of those groups' rows. The named-group rows therefore overlap, and their sum can exceed the organization total. For the true total, he runs the same query without `group_by[]`:

```bash
curl -G https://api.anthropic.com/v1/organizations/analytics/usage \
    -H 'anthropic-version: 2026-10-21' \
    -H 'anthropic-beta: analytics-usage-cost-2026-08-24' \
    -H "Authorization: Bearer $ANTHROPIC_API_KEY" \
    -d 'starting_at=2026-09-01T00:00:00Z'
```

This beta endpoint accepts an Admin API key or a key with the `read:analytics` scope. It is unavailable to organizations with HIPAA readiness enabled.